**Worked example: from review memo to a NEEDS CHANGES summary**

Suppose the saas-msa-review skill in Anthropic's claude-for-legal commercial-legal plugin has produced a memo on a dashboard tool. The stakeholder-summary skill tells Claude to compress that memo, or one from vendor-agreement-review, and not to review the contract again.

In this hypothetical, the memo lists five findings, and the skill's translation table gives each a business meaning:

- "No termination for convenience": the company is committed for the full term even if it stops using the tool.
- "Liability capped at 12 months fees": recovery is limited to a year's worth of payments if the vendor breaks something.
- "No IP indemnity": the vendor need not defend the company against a suit claiming the tool infringes a patent.
- "Subprocessor list not disclosed": the company doesn't know what other companies can access its data through the vendor.
- "SLA credits capped at 10% of monthly fee": downtime brings a small credit that won't cover its cost to the business.

Assume the memo rates three of these 🔴 or 🟠. The summary remains two paragraphs, and the second gives the count, the main issue and an honest forecast. The work-product header is omitted here.

```markdown
**[Counterparty] [Agreement type]** — NEEDS CHANGES

This is the contract for the dashboard tool the marketing team wants.

We're going back to them on 3 things before this is ready. The main one:
once we sign, we're locked in for the full term — we can't just cancel if
we stop using it. This might be a sticking point — will keep you posted.

**What you need to do:**
- [ ] Nothing yet — I'll let you know when it's back from them.
```

The template's alternative checklist item is a decision for the stakeholder: if the vendor won't budge, accept an alternative or walk away.